`BrowserTool` is the custom tool through which Claude controls the browser in Anthropic's claude-quickstarts `browser-use-demo`. It has an explicit input schema, which gives the developer full control over the tool interface. Its `to_params` method returns the name `browser`, a description and the schema:

```python
browser_tool = BrowserTool()

def to_params(self):
    return {
        "name": "browser",
        "description": BROWSER_TOOL_DESCRIPTION,
        "input_schema": BROWSER_TOOL_INPUT_SCHEMA,
    }
```

Both constants are in `browser.py` and form a complete example from which developers can start their own browser automation tools.